**The post-processing contract for Zoom Scribe output**

"Confirm Post-Processing Contract" is a step in the Scribe 5-Minute Preflight Runbook of the partner-built Zoom plugin for Claude. It asks for two decisions about a Zoom Scribe integration. The first is what form of transcript the downstream code expects: `text_display`, segments, or word-level timings. The second, to be settled before shipping, is whether the integration requires channel separation or diarization.